**When does Anthropic's clinical-trial-protocol skill call for an outside safety board, and what happens if a trial doesn't have one?**

The skill's Section 10.6 guidance lists a data and safety monitoring board or safety monitoring committee (DSMB/SMC) as required for high-risk studies with mortality or morbidity endpoints, serious toxicities, vulnerable populations, blinded trials with interim analyses and large multi-site trials. NIH-funded studies are also listed, on a risk-based footing. A board is listed as not required for low-risk, short-duration or small studies with internal monitoring. Without a DSMB, oversight comes from internal monitoring by the medical monitor or sponsor, periodic safety review, and institutional review board (IRB) review at continuing review.